Morning Consult ran a survey commissioned by Zoom that measured time pressure in hybrid work. It found that 82% of leaders and 72% of employees did not have enough time between meetings or chats to complete their tasks. It also found that over one-third of leaders, 35%, spent three or more hours a day on in-person meetings or email. Anthropic's case study on Zoom AI Companion cites these results.